**Compatibility sheet: Claude Messages API**

*Status.* Stable. Standard calls that generate Claude responses qualify for zero data retention (ZDR), subject to restrictions on Covered Models.

*Platforms.* The stable status applies on each of these:

| Provider | Platform names |
| --- | --- |
| Anthropic | Claude API |
| AWS | Claude Platform on AWS; Amazon Bedrock; Amazon Bedrock (bedrock-runtime) |
| Google Cloud | Claude Models on Google Cloud (Anthropic managed); Claude Models on Google Cloud (Google managed) |
| Microsoft | Microsoft Foundry |

*Models.* Twenty model IDs are supported:

| Family | IDs |
| --- | --- |
| Opus | `claude-opus-5-6`, `claude-opus-5-5`, `claude-opus-5`, `claude-opus-4-8`, `claude-opus-4-7`, `claude-opus-4-6`, `claude-opus-4-5-20251101` |
| Sonnet | `claude-sonnet-5-6`, `claude-sonnet-5-5`, `claude-sonnet-5`, `claude-sonnet-4-6` |
| Haiku | `claude-haiku-5-5`, `claude-haiku-4-5-20251001` |
| Fable | `claude-fable-5-2`, `claude-fable-5-1`, `claude-fable-5` |
| Mythos | `claude-mythos-5-2`, `claude-mythos-5-1`, `claude-mythos-5`, `claude-mythos-preview` |

*Parameters to leave out.* Do not send `temperature`, `top_p` or `top_k`; shape Claude's output through the prompt. What happens when a request includes one depends on the API version. With `2026-10-21` or a later version, the outcome is a 400 error whichever model is named. With a version older than `2026-10-21`, the risk is narrower but real: Claude Mythos Preview, along with Claude 4.7 and later models, can answer with a 400 error. A request that omits all three parameters avoids this error on either side of the version boundary.